**Allowing an action from a hook that could block it**

Letting an action go ahead on a Claude Code event that uses top-level decisions takes no approval value. The hook either exits 0 and outputs no JSON at all, or prints JSON that lacks the decision key. Stopping the action is the only thing the key can express, as in `{"decision": "block", "reason": "Test suite must pass before proceeding"}`. The string `"block"` is the sole value defined for the top-level `decision` field.